**Q: I set `settingSources: ["user"]` in my TypeScript Agent SDK app, but I'd rather see proof than take it on faith. How can I test that the directory's hooks are really skipped?**

Use a hook that leaves evidence behind:

1. Create a test directory whose `.claude/settings.json` has a `SessionStart` hook that writes a file.
2. Point the `cwd` option at that directory and run your query with `settingSources: ["user"]`. The file doesn't appear, which confirms that the session skipped the directory's hook.
3. Remove the `settingSources` option and run the query again. This time the file appears.

The second run shows what happens when the option is omitted: the session runs commands from the working directory at startup. In Python, the option to set and remove is `setting_sources=["user"]`.